**Q: My Claude Code `Setup` hook doesn't fire when I launch normally. I assumed it ran at every startup. Is it broken?**

It is behaving as designed, because `Setup` is not a general startup event. Claude Code fires the `Setup` hook event only in these cases:

- You start Claude Code with `--init-only`.
- You start it with `--init` in `-p` mode.
- You start it with `--maintenance` in `-p` mode.

Note that the `-p` condition applies to `--init` and `--maintenance`. The event is meant for one-time preparation in CI or scripts. For something that should run whenever a session begins or resumes, attach the hook to `SessionStart` instead.